**Q: Does Anthropic's own legal department actually use Claude, and for what?**

It does. Anthropic's guide "How Anthropic's Legal team uses Claude" describes four Claude-powered workflows that the company's legal team has built into daily practice. They are marketing review, outside business activity review (conflict-of-interest checks for employees who want to consult or join a nonprofit board), privacy impact assessments, and contract redlining. The four have two things in common. Each one targets work that follows a standard shape, and in each one a lawyer reviews the work before anything moves downstream.